The Sent connector for Claude has a compliance feature that checks SMS sender requirements by country and by number type. The number types it covers are 10DLC, toll-free, short code, local, mobile and alphanumeric sender ID. It can also produce a setup plan with the required fields. The two compliance tools are `compliance.requirements` and `compliance.setup_plan`.